Infor's plugin for Claude, according to its marketplace listing, unlocks Claude for Infor apps with Velocity Suite. The listing says users get live answers and can take action in four areas: orders, inventory, production and finance. It also states a boundary on this access, namely that everything happens within the user's own Infor permissions.